After a skincare label drops one product line and launches another, its brand manager, Ines, finds that her tracking of AI answers is out of date. Some rivals no longer matter, new ones have appeared, and several subjects she followed are obsolete. She wants to know whether she can change the setup from Claude.

OpenLens, the Claude marketplace plugin that measures how a brand appears in AI-generated answers, lists tools that add and remove items as well as tools that read data. Four of them add: `add_competitors`, `add_prompt_attributes`, `add_prompts`, and `add_topics`. Four delete: `delete_competitors`, `delete_project`, `delete_prompts`, and `delete_topics`. For prompt attributes, the listed counterpart to adding is `archive_prompt_attributes`.

With OpenLens connected to Claude, the names matching Ines's cleanup are `delete_competitors` and `add_competitors` for rivals, and `delete_topics` and `add_topics` for subjects.